# How to Page Through a Managed Agents Thread's Events with curl

This procedure reads all events of one thread using List Session Thread Events, a beta Managed Agents endpoint of the Claude API.

**1. Make the first request.** Set `SESSION_ID`, `THREAD_ID` and `ANTHROPIC_API_KEY` in your shell, then run:

```bash
curl https://api.anthropic.com/v1/sessions/$SESSION_ID/threads/$THREAD_ID/events \
    -H 'anthropic-version: 2026-10-21' \
    -H 'anthropic-beta: managed-agents-2026-04-01' \
    -H "Authorization: Bearer $ANTHROPIC_API_KEY"
```

The API key travels as a bearer token in the `Authorization` header. Anthropic's examples for this endpoint pair the beta value `managed-agents-2026-04-01` with the version value `2026-10-21`, and the command above does the same.

**2. Decide whether to set `limit`.** This query parameter is optional. It is a number in int32 format and can be at most 1000.

**3. Check `next_page` in the response.** The field is an opaque cursor, a string that stands for the next page of results and is not meant to be parsed. An example value is `page_MjAyNS0wNS0xNFQwMDowMDowMFo=`. When the field is null, no more results remain.

**4. Request the next page.** Store the cursor in a variable such as `CURSOR` and send it in `page`, the endpoint's optional string query parameter:

```bash
curl -G https://api.anthropic.com/v1/sessions/$SESSION_ID/threads/$THREAD_ID/events \
    --data-urlencode "limit=1000" \
    --data-urlencode "page=$CURSOR" \
    -H 'anthropic-version: 2026-10-21' \
    -H 'anthropic-beta: managed-agents-2026-04-01' \
    -H "Authorization: Bearer $ANTHROPIC_API_KEY"
```

**5. Repeat steps 3 and 4** with each new cursor, and stop at the response whose `next_page` is null.